A subject is the value that a self-hosted Claude Managed Agents server uses to filter scheduled deployments (agents run at set times) by creator. Look it up in your identity provider: it's the person's `sub` claim unless you set `subject_claim` to another claim. Percent-encode it and send it in the `created_by_ids[]` query parameter when listing scheduled deployments. The request needs both betas, `managed-agents-2026-04-01` and `self-hosted-2026-12-01`, or the server lists everyone's deployments. Confirm that each result names the person as its creator before you archive it.